Platform support for Agent Skills, Claude's modular packages of instructions and resources, is stable in four places: the Claude API, Claude Platform on AWS, Claude Models on Google Cloud (Anthropic managed), and Microsoft Foundry. Foundry comes with two conditions. Skills work there only on deployments hosted on Anthropic, and the skill version download endpoint, `GET /v1/skills/{skill_id}/versions/{version}/content`, is not supported on Foundry.